# Troubleshooting: a customer's Claude Platform OAuth access token stopped working

**Applies to:** `billing:attribution` connections in the Claude Platform OAuth beta, which bill a customer's Claude organization for Claude API requests.

**Symptom:** A token that has not reached its expiry is refused.

**First, check the endpoint.** This token authenticates as your app's operator service account, and it is valid only on a documented list of endpoints. On `/v1/messages` and `/v1/chat/completions` it bills the connection's customer. An unlisted endpoint refuses it even when the connection is healthy.

**Next, look at the error.** The Claude API returns `user_profile_billing_not_authorized` for requests that bill a customer whose connection has ended. An ended connection's tokens stop working too.

**Then look for a revoking event.** Any of the following revokes the connection's tokens, including the access token in current use:

- *Someone unlinked.* Either the customer or your app can do this.
- *The workspace was archived.* The tokens run in the app's default workspace, held in the `connection_token_workspace_id` setting, so check that workspace's state.
- *A newer approval took over.* If the customer approved a fresh authorization request for the same user profile with different scopes, and your app exchanged the resulting code, the new connection replaced the old one. Use the tokens from that exchange.
- *Your app revoked a token.* Sending one of the connection's tokens to `https://auth.claude.com/v1/oauth/revoke` affects the whole set.
- *An old refresh token was replayed.* When a refresh has already replaced a refresh token and that token is presented again more than 30 seconds later, everything is revoked. Two workers holding different saved copies could cause this, as could a restart that loads an outdated value.